**We've got a big catalog of tools for our Claude API assistant, and most chats only touch a few. I'd love to bring tools in when they're needed, but I don't want to give up my cache hits. Is there a pattern for that?**

Combine `defer_loading` with tool search. Begin the conversation with a small set of always-loaded tools, cached with prompt caching, and defer the rest of the catalog with `defer_loading`. Additional tools are then discovered through tool search as the conversation calls for them.

Deferred tools are excluded from the system-prompt prefix, and a discovered definition is appended to the conversation history as a `tool_reference` block. Because the prefix never changes, you keep the same cache hit across every turn.